"Tool-agnostic" is the term that the Customer Support plugin's `CONNECTORS.md`, in `anthropics/knowledge-work-plugins`, applies to plugins. According to that document, plugins describe their workflows in terms of categories, such as support platform, CRM and chat, rather than specific products. A configuration file named `.mcp.json` does pre-configure specific MCP servers, which are the servers through which tools get connected. Those pre-configured choices are not the only ones allowed, since the document states that "any MCP server in that category works."